You can leave forced tool use, stop sequences and an output format configured on a Claude SDK tool runner and still have it summarize the conversation through on-demand compaction (a beta, `compact-2026-09-04`). The runner holds those settings back for the one compaction request, where the API would refuse them, and resends them afterward. Seeing a 400 caused by one of them on that request is the signal to move to the newest SDK release. The affected parameters are `tool_choice` of type `tool` or `any`, `stop_sequences`, and `output_config.format`.